Praxis AI can adopt new Claude models as they are released, according to its CEO, David James Clarke IV. "When new Claude models launch, we can seamlessly switch to them in Bedrock with zero downtime," he said, referring to Amazon Bedrock, the AWS service through which Praxis accesses Claude. He called day-one access to Claude's latest capabilities invaluable in education, where improvements in AI directly affect student outcomes.